**Design note: the filesystem a self-hosted worker needs for memory stores**

*Scope.* Hosts for self-hosted workers in Claude Managed Agents (beta) whose sessions attach memory stores. A worker mounts each store in a directory under `/mnt/memory` when it claims the session.

*Requirement 1: the worker's user can create directories there.* Provisioning creates the path and hands it to that user, shown here as `worker`:

```bash
mkdir -p /mnt/memory
chown worker /mnt/memory
```

A host that skips this produces the log lines `cannot create the memory store's folder` and `the worker host must make this mount path writable`. macOS hosts follow separate preparation steps instead.

*Requirement 2: the store's path is free at mount time.* The message `something already exists at the memory store's path` has two origins. Either a second session on this filesystem holds the path, or a previous worker was killed before teardown and left its directory behind. If two sessions sharing a store must run concurrently, they have to be isolated from each other.

*How a violation appears.* Both problems fail the work item, yet the session raises no error event. Shortly after the claim it rests in `idle` with the stop reason `requires_action`. Only the worker log names the cause.

*Recovery.* Correct the host, then send `user.interrupt` to the session. Its work returns to the queue, and the next claiming worker retries the mount. Sending the event before the repair just lets a worker on the same host meet the same fault.